Prompt injection reaches the computer use tool through what Claude sees on screen. With a model that supports the tool, such as `claude-opus-5-6`, commands on a webpage or inside an image are in some circumstances followed even though they conflict with the developer's instructions. Such content can also cause mistakes. The recommended response is to isolate Claude from sensitive data and sensitive actions.